Comment summaries for a video-game forum come from Claude Haiku 4.5 (`claude-haiku-4-5`). The developer is budgeting an upgrade to Claude Sonnet 5.6 (`claude-sonnet-5-6`) by reusing last month's token totals, and the existing Messages API code sets `top_p` and starts the assistant's reply for it.

The budget moves up for two separate reasons. Claude Sonnet 5.6 has a higher price per token than Claude Haiku 4.5, and the same text turns into about 30 percent more tokens, so last month's totals are too low.

The code needs edits as well. On Claude Sonnet 5.6, four things return errors: thinking budgets, sampling parameters (`temperature`, `top_p`, `top_k`), prefill (a prefilled assistant turn at the end of `messages`), and forced tool use. The developer drops `top_p` and the prefilled turn. The biggest change is that thinking on Claude Sonnet 5.6 is always on, whether or not the request asks for it.